**Home folders where nothing can run**

Ravi manages Linux render nodes whose home folders are mounted so that files can be stored but not executed. Artists want to use Claude Desktop on those nodes.

For an SSH remote session, Claude Desktop runs two programs on the host: a remote server and Claude Code. By default, both run from each SSH user's home directory, which a `noexec` mount blocks. Preinstalling the programs on the host is the answer. It fits when hosts don't run programs from home directories, for example under a `noexec` mount or an application allowlist, and when policy has root install programs.

Ravi installs both programs in the root-owned folder `/usr/libexec/claude-desktop-ssh` and sets `sshHostProgramsPreinstalled` to `true`. The key works with Linux hosts only and requires Claude Desktop 6.6395.0 or later (6.6395.1 or later on a Mac).